**Troubleshooting: finding a topic in the "Claude with Amazon Bedrock" course**

These entries cover topics that are easy to look for in the wrong module of the Claude Academy course "Claude with Amazon Bedrock".

**Problem: two lessons mention structured data.**
Both exist. "Structured data" is the last lesson of Working with the API, after accessing the API, making a request, multi-turn conversations, system prompts, temperature, streaming and controlling model output. "Structured data with tools" is a separate lesson in Tool use.

**Problem: multi-turn conversations appear twice.**
The plain version is in Working with the API. "Multi-Turn conversations with tools" is in Tool use, where it follows tool functions, JSON Schema for tools, handling tool use responses, running tool functions and sending tool results. Adding multiple tools, batch tool use, structured data with tools, flexible tool extraction and the text editor tool come after it.

**Problem: prompt caching is missing from Working with the API.**
Open Features of Claude. It holds the lessons on prompt caching and on the rules of prompt caching, together with extended thinking, image support, PDF support and citations.

**Problem: no lesson on grading appears under Prompt engineering.**
Grading is taught in Prompt evaluations, which has one lesson on model based grading and another on code based grading. Earlier lessons in that module present a typical eval (evaluation) workflow, generating test datasets and running the eval.

**Problem: system prompts are not listed in either prompt module.**
The system prompts lesson is part of Working with the API, between multi-turn conversations and temperature.